**What does the AWS side need before a self-hosted Claude Managed Agents server can invoke Claude models on Amazon Bedrock? I'm writing the policy now.**

Two things are needed for model calls under `inference.provider: bedrock`. First, enable the models that you use in the AWS account. Second, grant these permissions to the AWS identity that the server signs its calls with:

* `bedrock:InvokeModel`
* `bedrock:InvokeModelWithResponseStream`

Grant both on the models and on the inference profiles that you use. Include the profiles because, by default, the server puts `us.anthropic.` before each model ID, which names a cross-region inference profile.

The server also reads Bedrock's model lists, which takes `bedrock:ListFoundationModels` and `bedrock:ListInferenceProfiles` on resource `*`, unless you set `inference.list_models` to `false`.